**No connection at all from a Java tool after the proxy is enabled**

An agent on a self-hosted Claude Managed Agents server may run a Gradle or Maven build that can't contact a single host. If the egress gateway is turned on, the explanation lies in how traffic leaves the sandbox. Every internet connection must pass through that proxy, `cma-egress`, and environment variables tell programs where it is. Java tools like these two ignore the variables, so they never find the gateway. The variables in question are `HTTPS_PROXY` and its related proxy variables.